**`ShowOnboardingRolePicker` in the TypeScript Agent SDK**

`ShowOnboardingRolePicker` renders a clickable row of role-picker chips during Cowork onboarding, letting the user pick their role and get a matching plugin installed. The tool takes no arguments, and the client defines the list of roles. A call to it blocks until the user responds.

```typescript
type ShowOnboardingRolePickerInput = {};
```